**I keep seeing Attention in the Claude marketplace. My understanding is that it only records phone calls and I'd have to export the notes by hand to get them anywhere else. Is that right?**

Going by Attention's Claude marketplace listing, that's mistaken on both counts. The listing says Attention "captures every call and email," so email is covered along with calls. It also says Attention extracts key insights from those conversations and "syncs intelligence to your other apps automatically," so the listing describes the transfer as automatic. These are the listing's claims about the product. The Attention connector then lets you search, analyze and act on those sales conversations directly from Claude.